Deciding which hosts a session may call through Claude Code's self-hosted Agent Proxy is not the job of an outbound allowlist on the proxy's machine. Outbound access is left open, and past the Anthropic hosts allowed by default, the choice of reachable hosts falls to your Claude Tag bundles. Who may connect to the proxy is settled by the network instead. Only your runners should get through to the listener, or to a TLS terminator placed before it, and the inbound rule shuts out every other client.